**One case against the whole set**

With an eval of 150 cases, a check that consumes at most one of them is small next to a pass that consumes all 150. That asymmetry is why a round of hill-climbing a Claude-powered app, meaning one change followed by a re-run of the fixed eval, is gated before its full pass. The gates are a premise probe for changed config levers such as `effort`, a printout of the runner's resolved scope, and a canary case ahead of unattended or expensive passes.